Printing the answer after a successful `client.Messages.New` call in Go takes a loop, because the text is held in blocks under `response.Content`. Each block's type has to be identified before its text is read, and Anthropic's Go SDK for the Claude API handles this with a type switch. The branch for `anthropic.TextBlock` reads `variant.Text`, and the expression being switched on is `block.AsAny().(type)`.

```go
for _, block := range response.Content {
    switch variant := block.AsAny().(type) {
    case anthropic.TextBlock:
        fmt.Println("Claude:", variant.Text)
    }
}
```